# How to replace the SSH settings folder on a Claude Desktop host

A Claude Desktop SSH remote session runs Claude Code on a remote host, and it can fail with the card `Couldn't start Claude Code on <host>`. When the card's details suggest that another account may have been able to change what `/etc/claude-desktop-ssh` holds, you build a fresh folder beside it and swap the two. Don't run `chown` or `chmod` on the existing file, because an account that has it open can still write to it.

Before starting, read Anthropic's warning about lost turns, which applies to this repair. Run every command as root in a terminal on the host.

**1. Build the new folder.** Put your own number of minutes in place of 60:

```bash
case $(stat -f -c %t /etc) in ef53 | 58465342 | 9123683e | 2fc12fc1) ;; *) echo "these lines are not for this kind of /etc"; false ;; esac &&
mkdir -m 0755 /etc/claude-desktop-ssh.new &&
printf '%s\n' '{"unattendedLimitMinutes": 60}' > /etc/claude-desktop-ssh.new/settings.json &&
chmod 0644 /etc/claude-desktop-ssh.new/settings.json
```

Should `mkdir` report that the `.new` folder exists, rename it and rerun. Stop if the output is `these lines are not for this kind of /etc`.

**2. Drop the time limit, if you want none.** Run `rm -f /etc/claude-desktop-ssh.new/settings.json`.

**3. Add your other files.** Anything else that administrators keep in the folder goes into `/etc/claude-desktop-ssh.new` now. Take it from your own copies, never from the old folder.

**4. Swap.** The old folder survives as `/etc/claude-desktop-ssh.old`:

```bash
test -d /etc/claude-desktop-ssh.new &&
mv -fT /etc/claude-desktop-ssh /etc/claude-desktop-ssh.old &&
mv -fT /etc/claude-desktop-ssh.new /etc/claude-desktop-ssh && echo swapped
```

**5. Restart** any container or sandbox into which the folder is mounted.